The database behind a knitting-pattern organizer adds a row every time someone logs in with a Claude account, and the renewal job happens to read the oldest row. Knitters who logged in twice now fail to renew.

The job is sending a replaced token. In Sign in with Claude (beta; behavior can change), a later sign-in with offline access, the approval that lets an app keep its access, ends the earlier tokens. Refreshing with a replaced refresh token returns `invalid_grant`. The storage fix is to keep only each user's newest refresh token.

When `invalid_grant` does arrive, the organizer treats the knitter as signed out and sends them to sign in again with offline access. An app that keeps tokens on each device lets the user start that sign-in, as it ends their tokens elsewhere. Expired tokens, an unlink and **Log out of all devices** produce the same error.